Version `v6.1.5.43366`, for Unreal Engine `v5.4.3`, was the Zoom Meeting SDK Unreal package observed locally, and it carried the name `zoom-meeting-sdk-unreal-engine-6.1.5-full`. That record comes from `versioning-and-compatibility.md`, titled "Unreal Versioning and Compatibility", a reference file in the `skills/meeting-sdk/unreal/references` folder of the partner-built Zoom plugin for Claude. The plugin helps plan, build and debug Zoom integrations and lives in the anthropics/knowledge-work-plugins repository on GitHub.